A consultancy for wind-farm developers runs two kinds of agent jobs on Claude Opus 5.5: open-ended site research and hard technical questions. It wants to know which would speed up most if the agent were aware of the clock.

Anthropic measured two changes together: telling the agent that time matters and showing it the elapsed time on every request. The savings were largest on DRACO research tasks, where a single Claude Opus 5.5 agent at `medium` effort took 47% less time and cost 60% less on the typical (median) task, with an average score 4.1 points lower. On HLE, the typical task took only 14% less time. On an internal physics set, it took 7% less time, and the score was 3.0 points lower. Given that spread, the consultancy should test each job type separately and check the score before adopting the changes.